**What to put in a request so that Claude can wait for a result**

Without a means of waiting, Claude could only recheck slow work repeatedly or end its turn with nothing to say. One extra item in the Claude API `tools` array solves this for async tools:

```json
{ "type": "wait_20261101", "name": "wait", "max_wait_seconds": 600 }
```

This is the wait tool. Its first two values never change, while `max_wait_seconds` can be dropped and `cache_control` can be added, as with other tools. A custom tool called `wait` is no substitute and can't share `tools` with this entry, so it needs a different name.